# Code review: shortening the support agent's system prompt

**Project:** customer-support breakout, Anthropic's agent-sdk-workshop repository

**Proposed change:** replace the starting `SYSTEM_PROMPT` in `config.py` with this text.

```text
You are a helpful customer support agent. Resolve tickets quickly.
```

**Verdict:** changes requested.

**Comment 1: three working instructions disappear.** The starting prompt includes these lines, and the proposed one has none of them:

```text
Look up the customer — their plan tier and history affect what you can offer
Search the knowledge base — most questions have a documented answer
If it requires account changes, refunds, or engineering work, add a note explaining your reasoning
```

The first two send the agent to gather evidence before it acts. The third makes it record its reasoning.

**Comment 2: "helpful" is left undefined.** When the prompt names no investigation steps, the breakout's agent treats "be helpful" as "give the customer what they asked for." That is a problem whenever the request rests on a wrong assumption.

**Comment 3: the result on ticket T-1050 is known.** The customer there reports two $149 charges, calls one a duplicate, and demands a refund, although the account is past due and both charges are valid. Under the proposed prompt, the agent typically processes the $149 refund with no account lookup at all. It adopts the customer's framing, reverses a legitimate charge, and gives away a month of service.

**Requested action:** restore the three instructions, then run the breakout and try T-1050.

```bash
./workshop breakout customer-support
```

The short prompt is still useful as a deliberate demonstration of the failure.